What stays behind after a Claude request that carries a JSON output schema or a tool marked `strict: true`? Only the schema does, in a cache that holds it for as long as 24 hours after it was last used. Prompt text and Claude's reply are not stored. Both request types share one grammar pipeline, so the answer is identical for each. These terms make up the qualified zero data retention (ZDR) eligibility of structured outputs, which comes with restrictions for Covered Models.